**Questions developers ask about credentials in the Anthropic Java SDK**

*Does my Java code need to contain an API key to call the Claude API?*

No. The default construction finds credentials on its own:

```java
import com.anthropic.client.AnthropicClient;
import com.anthropic.client.okhttp.AnthropicOkHttpClient;

AnthropicClient client = AnthropicOkHttpClient.fromEnv();
```

`fromEnv()` resolves credentials from `ANTHROPIC_API_KEY`, or from `ANTHROPIC_AUTH_TOKEN`, or from a profile created by `ant auth login`. For local development this is the preferred form, and a key should not be hardcoded.

*I have neither environment variable set, but I ran `ant auth login`. Is that enough?*

Yes. The login profile is one of the three places that `fromEnv()` can take credentials from, so the one-line construction above stays as it is.

*Why does the builder have an `apiKey` method at all?*

It covers the case in which the program must inject one specific key:

```java
AnthropicClient client = AnthropicOkHttpClient.builder()
    .apiKey("your-api-key")
    .build();
```

Without that requirement, go back to `fromEnv()`.

*My key is not scoped to one workspace. How do I say which workspace I mean?*

Send the workspace id in the `anthropic-workspace-id` header. The builder also offers `fromEnv()`, so the credentials still come from the environment while `putHeader` supplies the header:

```java
AnthropicClient client = AnthropicOkHttpClient.builder()
    .fromEnv()
    .putHeader("anthropic-workspace-id", "wrkspc_...")
    .build();
```

Replace `wrkspc_...` with your workspace's id.

*Why are there two imports?*

The two classes live in different packages. `AnthropicClient`, the type of the variable, is in `com.anthropic.client`. `AnthropicOkHttpClient`, which supplies `fromEnv()` and `builder()`, is in `com.anthropic.client.okhttp`.